**Q: I've always treated `tool_use_id` as one-to-one: one call, one `tool_result`. Does that still hold for async tools on the Claude Messages API?**

No. An async call is answered more than once. Your application replies right away with a `tool_result` block that has `status: "running"`, which leaves the call open. Later it sends another `tool_result` block with the same `tool_use_id`. A block without the running status is the final result and ends the call.

The first block, sent immediately:

```json
{ "type": "tool_result", "tool_use_id": "toolu_01", "content": "Started job 12. The tests are still running.", "status": "running" }
```

The later block, sent when the tests finish:

```json
{ "type": "tool_result", "tool_use_id": "toolu_01", "content": "227 passed, 1 failed: test_login" }
```